To judge how current a saved fact is in Claude Code's auto memory (the notes Claude keeps for itself between sessions), look at the top of the memory file. If the file starts with YAML frontmatter, Claude Code stamps the write time there when Claude writes it, in ISO 8601 format. Claude sees the same timestamp on reading the memory back. The frontmatter field that carries this time is named `modified`.